Aisha's price-tracking script builds a fresh API client before every batch, because a second call on the same object mixes old results with new ones.

Removing the stored state makes that workaround unnecessary. The Claude Cookbook recipe "Memory & context management with Claude Sonnet 4.6" (published May 22, 2025) shows this in a Python code review that Claude performed with its memory tool, which saves notes to files between conversations. Claude pointed out that a client holding `responses` and `error_count` as instance variables mixes results when `fetch_all()` is called twice and needs a manual reset between calls.

In Claude's fixed `AsyncAPIClient`, the constructor keeps only the base URL, and `fetch_all()` returns its results to the caller:

```python
def __init__(self, base_url: str):
    self.base_url = base_url
```

With no shared mutable state (instance data that concurrent tasks change), the client is reusable. Aisha can create it once and safely call `await client.fetch_all(endpoints)` multiple times.